# How to finish adding a flow with `/add-commerce-flow`

The commerce-builder plugin for Claude Code, in the GitHub repository `anthropics/commerce-agents`, includes `/add-commerce-flow <flow>`, which adds one shopping or merchant flow to an existing commerce agent. Once the flow's skill is copied and its tools are wired, two steps remain: writing starter eval cases (Step 4) and verifying the work (Step 5).

**Write the starter cases.** Claude puts a few cases for the new flow into the project's `evals/` directory. The commerce-evals skill defines the shape of a case, and building the suite is the job of a separate command, `/author-commerce-evals`. Four rules apply:

- Cases use real ids from the user's own catalog.
- Every refusal case comes with a case that the agent must serve.
- A case that the project cannot support yet is given a skip reason.
- Hostile listings are supplied by an eval-time overlay or a fake backend, as the commerce-evals skill describes.

**Verify, in order.**

1. Confirm that the skill index in the static prompt lists the flow. The place to look is `SkillRegistry.names`, or its equivalent in a ported project.
2. Run the linter on the changed backend, along with the type checker when the project has one. On a port, the registry and executor must pass too.
3. Load the cases in the project's harness. At minimum they must parse as JSON.
4. Update the decision record, which is the `## Commerce agent decision record` section of the project's `CLAUDE.md`, to show that the flow is indexed and which methods are wired. Claude then suggests `/author-commerce-evals`.